`news-reader` is the tier of the Meeting Prep Agent managed-agent template, in Anthropic's anthropics/financial-services repository, that touches untrusted documents. The template classes client-provided documents and inbound emails as untrusted. `news-reader` has the `Read` and `Grep` tools only, and it has no connectors. Its sibling tiers, `profiler` and `pack-writer`, do not touch untrusted documents.